**Nested task execution in SEP-1686**

Nested task execution was described as future work in SEP-1686, the Model Context Protocol (MCP) tasks proposal created 2025-10-20, and was not part of its design. In that model a task could spawn subtasks, each with its own task ID associated with the parent. The server would track subtask completion and use it to advance the parent task. Until every required subtask finished, the parent would remain pending, potentially in a new `tool_required` status. SEP-1686 is a historical record; the current MCP specification is authoritative.